**Q: Which `anthropic-*` headers does the Managed Agents call for posting session events take? Are any of them marked required?**

The beta Send Events endpoint in the Claude API, `POST /v1/sessions/{session_id}/events`, defines three such headers, and all three are optional:

- `anthropic-version`, a string
- `anthropic-beta`, an array of beta names
- `anthropic-workspace-id`, a string

A typical curl request to `api.anthropic.com` sets the first two alongside the content type and credentials:

```bash
-H 'Content-Type: application/json' \
-H 'anthropic-version: 2026-10-21' \
-H 'anthropic-beta: managed-agents-2026-04-01' \
-H "Authorization: Bearer $ANTHROPIC_API_KEY"
```

Anthropic's example request for Claude Platform on AWS uses the third one as well, in the form `anthropic-workspace-id: $ANTHROPIC_AWS_WORKSPACE_ID`.